**How the Confidence plugin connects and what its flag tools do**

The Confidence plugin for Claude Code reaches the Spotify Confidence platform through MCP (Model Context Protocol) servers. Over that connection it supplies tools for six operations on feature flags: create, list, update, resolve, target and archive. A Claude Code user can therefore add a new flag, see the existing ones, change one, resolve its values, target it, or archive it directly from the editor.